# Glossary: five terms for the code execution tool

These terms come up when you read a Messages API call on Claude Platform that uses code execution. They refer to this Python SDK request:

```python
import anthropic

client = anthropic.Anthropic()

response = client.messages.create(
    model="claude-opus-5-6",
    max_tokens=4096,
    messages=[{"role": "user", "content": "Run a simulation of 10,000 dice rolls and report the totals."}],
    tools=[{"type": "code_execution_20250825", "name": "code_execution"}],
)
```

**Tool entry.** The object in the `tools` array that switches the feature on. Its `type` carries a dated version, here `code_execution_20250825`, and its `name` is `code_execution`. None of the three current versions needs an `anthropic-beta` header.

**Bash commands.** One of the two capabilities that the tool supplies automatically. It lets Claude run shell commands for system operations.

**File operations.** The second capability, which covers creating, viewing and editing files directly, code files included. A supported model such as `claude-opus-5-6` first weighs whether running code would help, and it may then mix the two capabilities in any combination within one request. Python work uses both: Python is already installed, so Claude writes the program with the file operations sub-tool and launches it with a Bash command.

**`server_tool_use` block.** A response content block that records a command Claude ran. These blocks alternate with their tool result blocks, and Claude's text comes after them.

**`container` object.** A top-level field of the response, outside the content blocks, that describes the sandbox in which the commands ran. Its `id` can be reused across requests.